**If a tool isn't in the legal plugin's `.mcp.json`, I assume the plugin can't use it. Correct?**

No. The CONNECTORS.md file of the Legal Productivity Plugin, in Anthropic's knowledge-work-plugins repository, states that plugins are tool-agnostic. They describe workflows in terms of categories, such as cloud storage, chat or office suite, rather than specific products. The `.mcp.json` file pre-configures specific MCP servers, but any MCP server in the same category works. A team whose chat tool differs from the pre-configured one, for example, can connect an MCP server for its own chat tool, because the plugin's workflows refer to the chat category and not to a particular product.